**Telling parallel permission requests apart (Python Agent SDK)**

When several permission requests run in parallel, code built on the Claude Agent SDK for Python needs identifiers to separate them. Version 0.1.52 supplied two, `tool_use_id` and `agent_id`, by exposing them in `ToolPermissionContext`. Agent information for hooks that follow a tool's lifecycle came in the earlier 0.1.46 release, which put the fields `agent_id` and `agent_type` on three input types: `PreToolUseHookInput`, `PostToolUseHookInput` and `PostToolUseFailureHookInput`.